To see each Claude API request from a .NET application in your traces, use the OpenTelemetry tracing support in the Anthropic C# SDK. A span is emitted for every request that the SDK sends, on the condition that the application's OpenTelemetry tracer provider includes the SDK's sources. The call that includes them is `AddSource`, with the argument `"com.anthropic.sdk.csharp*"`.

```csharp
// Part of the OpenTelemetry tracer provider configuration
.AddSource("com.anthropic.sdk.csharp*")
```